A product manager at a travel company is planning a feature in which an assistant books and pays for trips on a customer's behalf. She asks her engineers what they could show if a customer later said, "I never agreed to that." A note in an ordinary log does not satisfy her.

AP2, the Agent Payments Protocol, addresses this. It is an open protocol for agent-driven commerce, and the Claude Cookbook's fraud-review agent for Claude Managed Agents uses it. AP2's credentials are called mandates, and there are two: a Checkout Mandate and a Payment Mandate. They are tamper-evident, cryptographically signed digital objects that prove a user authorized a payment, and together they form an auditable chain. Her engineers can see them in use in that Python example, where the agent checks the mandate through a `verify_mandates` tool before analyzing a transaction's behavior.